A product manager at a small software company keeps a running log of changes to the tools her team relies on. A colleague mentions that Anthropic's design tool got better at respecting a team's own buttons and layouts, and she wants the date and the official wording for her log.

The entry she needs appeared in the claude.com changelog on June 17, 2026, labeled Beta. Its title is "Claude Design now follows your design system." Anthropic summarized the update in one line: "Claude Design keeps to your components across projects, edits on the canvas, and hands off to Claude Code."

For her log, she records three changes under that date: components carry across projects, designs can be edited on the canvas, and finished work can be passed to Claude Code. She also notes that the update was announced as a beta.